# How /draft-response prepares before writing

The `/draft-response` skill in Anthropic's customer-support plugin has five workflow steps: understand the context, research context, generate the draft, run quality checks, and offer iterations. No customer text is written until the third step. This guide follows the two that precede it.

**Step 1: read the request.** Claude is told to parse the user's input and determine six things.

- *Customer:* who the communication is for.
- *Situation type:* question, issue, escalation, announcement, negotiation, bad news, good news or follow-up.
- *Urgency:* whether the matter is time-sensitive and how long the customer has waited.
- *Channel:* email, support ticket, chat or other, with formality adjusted accordingly.
- *Relationship stage:* new, established, or frustrated/escalated.
- *Stakeholder level:* end user, manager, executive, technical or business.

**Step 2: gather background.** The skill refers to tools by placeholders that begin with `~~`, and it tells Claude to collect relevant background from those that are available.

From `~~email`, Claude looks for previous correspondence on the topic, commitments or timelines already shared, and the tone of the existing thread. From `~~chat`, it looks for internal discussions, guidance from product, engineering or leadership, and how similar situations were handled. From `~~knowledge base`, it takes official documentation, product roadmap information if shareable, and policy or process documentation.

Two placeholders are marked "if connected". When `~~CRM` is connected, it supplies account details and plan level, contacts and key stakeholders, and previous escalations or sensitive issues. When `~~support platform` is connected, it supplies related tickets and their resolution, known issues or workarounds, and SLA status and response time commitments.